The browser use and computer use classes in Anthropic's Python and TypeScript SDKs, in beta as of October 7, 2026, divide the work between SDK and developer. The SDK has three jobs: it runs the tool loop, applies the URL and file policies that the developer sets for the browser, and calls the developer's approval callback. According to Anthropic, the developer writes only the part that is specific to their setup.